In the US, the suggested first stop for a non-lawyer seeking a lawyer is the state bar's referral service. In England & Wales it is the SRA or the Bar Standards Board; in Scotland, Northern Ireland, Ireland, Canada or Australia it is the Law Society; anywhere else, the local equivalent. Going to the professional regulator's referral service as the quickest route is the advice given at the compliance-certification gate of gap-surfacer, a skill in Anthropic's regulatory-legal plugin from the claude-for-legal GitHub repository.